Admins who would rather not review every request for a higher spend limit by hand can encode their approval policy in a scheduled job. Members whose present cap falls below a chosen threshold might be approved automatically, while those with larger caps go to manual review. The job follows three steps: fetch what is pending, evaluate the policy, then approve or deny. In Claude Enterprise organizations, the Spend Limits API supports this through its `spend_limit_increase_requests` endpoints, and the present cap used in the policy is the effective `amount` carried on each pending request.